**Claude Code mod: how to open a pane and put content in it?**

**Answer:** It takes two steps. A pane, the sidebar or framed region a mod can fill, appears when your mod calls `$.ui.open` with an `id` you choose. Opening it draws nothing by itself. Claude Code then fires `ui.render`, and your hook filters on `{ component: 'Pane' }` and checks that `e.requestId` is your `id`, which leaves other mods' panes alone.

```javascript
on('command.run', { command: 'hello-tabs' }, async ($) => {
  await $.ui.open({ id: 'hello-tabs' })
  return {}
})

on('ui.render', { component: 'Pane' }, async ($, e, next) => {
  if (e.requestId !== 'hello-tabs') return next(e)
  const { Text } = $.ui.resolve(e)
  return Text({ children: ['Hello'] })
})
```

This JavaScript example assumes the mod registered a `hello-tabs` command with `$.command.register`.